Adding a feature to Anthropic's Browser Automation Demo, or changing how it behaves, means editing the tool's code and then rebuilding the Docker image. Live Python code updates are possible because of a volume mount. The file to edit is `browser_use_demo/tools/browser.py`, found in the `browser-use-demo` folder of the claude-quickstarts repository on GitHub.